**How do I turn on spend limits in a Claude apps gateway?**

*I run a Claude apps gateway for my team and want to cap what each developer spends. Is that a separate service, or something in the config?*

It lives in the config. Add the optional `admin` section to `gateway.yaml`, the single YAML file that configures the Claude apps gateway. That section switches on two things. First, it enables the `/v1/organizations/spend_limits` endpoint, which mirrors Anthropic's public Admin API. Second, it starts per-developer spend enforcement on `/v1/messages`. The keys inside `admin` turn the feature on and tune it, covering admin authentication, retention periods, and how group caps combine. The gateway reads `gateway.yaml` once, at startup.